**Q: Our workflow defines a custom MCP server through `mcp_config`. After moving to Claude Code Action v1.0, how do I supply it, and does it have to be inline?**

In Claude Code Action v1.0, the `mcp_config` input is deprecated. Custom MCP servers are passed with the `--mcp-config` flag in `claude_args`, the input that carries Claude Code CLI arguments. The flag accepts inline JSON, with the same `mcpServers` object that v0.x used:

```yaml
- uses: anthropics/claude-code-action@v1
  with:
    claude_args: |
      --mcp-config '{"mcpServers": {"custom-server": {"command": "npx", "args": ["-y", "@example/server"]}}}'
```

Inline JSON is not required, because the configuration can also come from a file path:

```yaml
- uses: anthropics/claude-code-action@v1
  with:
    claude_args: |
      --mcp-config /path/to/mcp-config.json
```